**Q: Our team uses neither Modal nor Kubernetes. Are we stuck rewriting the Claude Cookbook's hosted Claude Agent SDK agent for another provider?**

A rewrite isn't necessary. The `hosting/Dockerfile` from the "Hosting your agent" notebook, which packages the Python research agent, ports to five other providers with a different deploy command:

- Fly Machines
- E2B
- Daytona
- Cloudflare Containers
- Vercel Sandbox

Each of them exposes port 8000 and gives you a URL. One job stays with you on every provider: mount something at `/data`, the directory where sessions live, so that conversations persist.